The `/chronology` skill in Anthropic's litigation-legal plugin (repository anthropics/claude-for-legal) gives Claude a scripted message for when document coverage of a period or custodian is thin. The message reports how many events were returned and offers four options: (1) point to additional sources such as a Bates range, folder or mailbox; (2) try a different MCP connector if one is configured; (3) search the web for public-record events in the window, with results tagged `[web search — verify]` and to be checked against a primary source before relying on them; or (4) stop and note the gap.